`/design-critique` and `/design-system` are two commands in the Design plugin for Claude Cowork. The first, `/design-critique`, comes already structured to review a screen and returns design feedback on usability, hierarchy and consistency. The second, `/design-system`, audits, documents or extends a design system. Where an admin manages plugins, the Design plugin may not be available yet.